**Editing pages and content in a Redocly project with Claude**

Content work in a Redocly project includes tasks such as adding a page, moving or renaming one, and deciding on file names and URLs. Links, images, page titles, front matter and Markdoc tags are part of the same work. Whenever content of this kind is written or changed, the Redocly plugin from the Claude marketplace has a skill for it, named `redocly-authoring`.